**Sending "Hello" from a Zoom Team Chat bot**

To make a bot post the word "Hello" in Zoom Team Chat, a payload of just `{ "text": "Hello" }` will not do. The text belongs in an item marked `"type": "message"`, placed in the `body` list of a `content` object:

```javascript
{
  "content": {
    "body": [
      { "type": "message", "text": "Hello" }
    ]
  }
}
```

The Zoom plugin's Team Chat troubleshooting guide, from Anthropic's knowledge-work-plugins repository, calls the flat version an incorrect content format, one of the common reasons chatbot messages fail to appear.